**Every call appears under the same name**

An architecture firm offers its staff a drafting assistant on a self-hosted Claude Managed Agents server. The firm's model gateway is meant to apply a usage allowance to each employee, but it sees a single caller for all traffic. The server uses the `azure` credential supplier, which gets Microsoft Entra ID tokens for the gateway.

This is how the supplier works: its tokens name the server's Azure identity and no person. A gateway that must know which person is calling needs `inference.credentials.supplier` set to `oauth_exchange`. There, the server calls an HTTP callback that you build, tells it which caller created the session, and exchanges the signed assertion it returns for an access token.

Teams whose gateway needs only the server's identity can stay with `azure`. Before relying on it, run a turn through the gateway under the same identity that the servers will use.